NADAC is the drug acquisition cost dataset that detector D23 uses in the fraud-detection skill of Anthropic's healthcare repository. It is published weekly, and the skill's REFERENCE-DATA.md gives this URL hint for it:

```
download.medicaid.gov/data/nadac-…-<MM-DD-YYYY>.csv
```

State Drug Utilization Data is the Medicaid dataset listed for detector D16. It is a data.medicaid.gov dataset, published annually, with data per state × NDC × quarter.